Four machines have carried a ferry operator's link between claude.ai and its crew-scheduling servers: a Kubernetes cluster, a VM, a second VM cloned from the first, and a test VM that is switched off. The engineer must decide which to inspect after revoking the setup token.

On an MCP tunnel in Claude Enterprise, revoking a setup token doesn't remove a certificate authority (CA) that it added, so an Owner compares CA fingerprints with **Certificates** on the tunnel's page. Print the fingerprint of every install of the tunnel, including stopped ones and any that share a cluster or host. On Helm, use each install's own name and cluster context. On Docker Compose, use each install's own deployment directory.

The switched-off test VM therefore counts. The second VM, if it was set up as an added host, uses its first host's CA. A forward proxy's CA is not expected in the list.